One script on the primary thread has become unnecessary, while its neighbors are still useful. The agent can look up the thread's open scripts and end just that one, after which the server closes whatever calls the script had open. In Claude Managed Agents with async tools (beta), the client asks for this in a `user.message` event. Nothing guarantees that the agent complies. For a stop that must happen, `user.interrupt` ends every open script on the threads it reaches.